**Q: Does `clear_tool_uses_20250919` act any differently on Claude Sonnet 5.6 than on the 5.5 models?**

Yes, in one respect: the model gets no advance notice. `clear_tool_uses_20250919` is the context editing strategy that clears old tool results from a conversation. Claude 5.5 and earlier models receive a warning before that clearing happens. Claude Sonnet 5.6 receives none.

As a result, Claude Sonnet 5.6 might fetch a cleared result again, so an agent could read the same file or repeat the same query later in a run. A second risk isn't new to this version: both Claude Sonnet 5.5 and Claude Sonnet 5.6 can make up values that were cleared. Check that your agent keeps the tool results it needs.